**Choosing an effort level for a managed agent**

A developer who wants a Claude Managed Agents agent to run Claude Opus 5.6 at high effort can't say so with the plain string `"claude-opus-5-6"`, which only names the model. The fix is to expand the `model` value into an object when creating or updating the agent:

```json
{"id": "claude-opus-5-6", "effort": "high"}
```

Here the ID moves into the `id` key, and the desired level travels beside it in the key called `effort`.